**Letting agents work without waiting in line**

Amara, a graduate student, has a script in which one Claude agent calls another and waits for it to finish. She wants several agents active at once and able to pass notes, but the frameworks she has tried bury the mechanics she wants to understand.

"Async multi-agent orchestration", a Claude Cookbook recipe from June 2026, strips the problem down to bare messaging and lifecycle mechanics. It presents two asynchronous patterns. The first is a fixed team of N agents that send peer messages to one another through a shared hub. The second uses async subagents that are spawned dynamically instead of being set in advance. If Amara knows her team size up front, the fixed team with a hub is the pattern to study. If the number of helpers depends on the task, she should start from the dynamically spawned subagents.